**Q: My Claude API cost tracker lumps all prompt cache writes together. Can I separate the short-lived ones from the long-lived ones, and what if that breakdown is missing?**

Cache-write tokens may be split by TTL (time to live) under `usage.cache_creation`, as `ephemeral_5m_input_tokens` and `ephemeral_1h_input_tokens`. Your code shouldn't assume the split is present. When it is absent, fall back to the aggregate `usage.cache_creation_input_tokens`. The Claude Cookbook cost optimization notebook handles it this way in Python, where `usage` is the response's usage block:

```python
cc = getattr(usage, "cache_creation", None)
w5m = getattr(cc, "ephemeral_5m_input_tokens", 0) or 0
w1h = getattr(cc, "ephemeral_1h_input_tokens", 0) or 0
if not (w5m or w1h):
    w5m = usage.cache_creation_input_tokens or 0
```

In the fallback case the aggregate lands in `w5m`, so the notebook bills it as 5-minute writes.